`organization_url_fetch_disabled` is returned with HTTP status 400 by the Claude Messages API (`POST /v1/messages`). It means that Anthropic has turned off three things for the organization: URL image and document sources, the `web_fetch` tool, and `mcp_servers`. The request cannot use any of them. The code appears in `error.details.error_code` in the response body.